**Q: Which Claude SDK versions have the helper classes for the browser use and computer use tools, and do they ship with a browser?**

Python SDK 1.12.0 and TypeScript SDK 0.132.0 added them, in beta, on October 7, 2026. The automation is yours to provide. You subclass one of the classes and write one method per tool, each calling your own browser or desktop automation.

The SDK takes on the surrounding work. It runs the tool loop, applies the URL and file policies that you set for the browser, and invokes your approval callback. The classes cover both the browser use tool and the computer use tool.